**Is the system prompt for Claude Opus 5 in the Claude apps public anywhere?**

*I chat with Claude Opus 5 on claude.ai most days and got curious about the instructions it runs under there. Does Anthropic show that text, or is it kept private?*

Anthropic publishes it. The system prompt that Claude Opus 5 uses on claude.ai and the Claude apps appears in the system prompts release notes for Claude Platform:

https://platform.claude.com/docs/en/release-notes/system-prompts/overview#claude-opus-5

The `#claude-opus-5` anchor at the end of that address points to the Claude Opus 5 entry. Take care not to confuse it with the similarly named system card, which is a separate document covering safety evaluations and deployment decisions for Claude Opus 5.